An engineering manager is asked to approve running an autonomous coding agent in the team's AWS account, and she wants to know what the container itself is allowed to do. The agent comes from Anthropic's riv2025-long-horizon-coding-agent-demo repository, an archived AWS re:Invent 2025 demo. Its infrastructure README says the container's permissions live in the Task Role, one of two IAM roles that the CDK stack creates. The Task Role grants:

- `logs:CreateLogStream` and `logs:PutLogEvents`, for logging
- `cloudwatch:PutMetricData`, scoped to the `ClaudeCodeAgent` namespace
- `elasticfilesystem:Client*`, scoped to the specific EFS file system, the stack's persistent file storage

So the metric permission covers one CloudWatch namespace and the storage permission covers one file system. Because the repository is unmaintained, its notice recommends reviewing these IAM policies against one's own threat model before deploying to any account that holds real workloads or data.